**Q: Zoom Video SDK for web runs on Safari 14 and later, correct?**

Correct, according to the web troubleshooting guide in the Video SDK skill of the partner-built Zoom plugin (anthropics/knowledge-work-plugins). That guide names three supported browsers for the Zoom Video SDK for web: Chrome 80+, Firefox 75+ and Safari 14+. Safari 14 is therefore the lowest Safari version on its list. Browser compatibility is the sixth and last item in the guide's quick diagnostic checklist, so when an integration misbehaves for a user, comparing that user's browser and version against these three minimums is one of the standard checks, alongside confirming that camera and microphone access was granted.